Drone pilots working for a roofing contractor bring back large aerial shots, and a script forwards them to Claude through Amazon Bedrock for a written summary of the shingles' condition. The script's author added a size check that reads each file's size on disk and wonders whether that is the right number to test.

It isn't. For Messages API image requests on Amazon Bedrock, each image may be at most 5 MB, and that limit applies to the base64-encoded data. Amazon Bedrock (bedrock-runtime) has the identical cap. The check should therefore run after encoding.

Two related rules hold on both platforms: base64 is the only accepted image source, and the total request size is lower, so several shots that each pass can still be too much together. Pre-resizing or cropping helps. Lossy compression such as JPEG also shrinks requests but can add harmful artifacts, so inspect what is actually sent.